**Which telemetry destination edits keep before-and-after values**

Only four telemetry destination settings have their old and new values captured in Claude's compliance activity feed: endpoint URL, traces URL, content mode and workspaces type. Other edits, such as state changes or a new workspace list sent through `workspace_ids`, are still logged, without those value pairs. For list edits, the individual workspaces added or removed are also recorded as `platform_telemetry_destination_workspace_added` and `platform_telemetry_destination_workspace_removed`. The update itself is listed in `GET /v1/compliance/activities` under the activity type `platform_telemetry_destination_updated`.